**What's the simplest way to break a thinking block on purpose so I can see how the Claude API reacts?**

Edit the system prompt. Start from a conversation holding a thinking block produced by Claude Fable 5.1, Claude Opus 5.5, Claude Sonnet 5.5 or Claude Haiku 5.5, the models where a failed prefix check can bring either a 400 error or no error. Change `system`, or add one if the conversation had none. The block now fails, because the prefix check requires `system`, `tools`, and earlier messages to match what existed when Claude produced it.

Send the conversation to that same model with the `thinking-binding-controls-2026-08-01` beta header, and keep `prefix_mismatch_behavior` unset. The response reveals which case that request gets, with no promise about later requests.